# What to Study After Your First Claude API Call

The Claude Platform quickstart ends once you have sent Claude a question and read its answer, using cURL, the `ant` CLI, or a short program built on an Anthropic SDK. That single request proves that your credentials and tooling work. The recommended next subject is the set of patterns for the Messages API, the interface that accepts messages and returns Claude's reply. It comes first because every Claude integration uses those patterns.

Three of the core patterns are named here, and there are others:

- **Multi-turn conversations**, which continue an exchange beyond one question and one answer.
- **System prompts**, a separate pattern that the quickstart request does not use.
- **Stop reasons**, which report why a response ended.

The guide called "Using the Messages API" teaches all three.

Broader exploration belongs after the basics feel comfortable. At that stage, one useful direction is the Features overview, a catalog of all Claude capabilities. Tools, context management, and structured outputs appear in it, alongside further features. The suggested order is therefore a first call, then the Messages API patterns, and then a survey of capabilities. A developer who has just seen the quickstart print its list of renewable energy search terms would read about conversations, system prompts, and stop reasons before browsing tools or structured outputs.